Computer use, a client tool on the Claude API, is offered under three `type` values. `computer_toolset_20260801` is stable and takes no beta header. Its beta predecessors are `computer_20251124`, paired with the header `computer-use-2025-11-24`, and `computer_20250124`, paired with `computer-use-2025-01-24`; each is available on the models listed for that version. Browser use has a shorter history: `browser_toolset_20260801` is its first version and requires no beta header.